**What should `ANTHROPIC_GOOGLE_CLOUD_LOCATION` be? I habitually set a region on every Google Cloud service, and `global` in the URL for Claude Models on Google Cloud (Anthropic managed) looks like a placeholder.**

`global` is the real value. It is the default when `ANTHROPIC_GOOGLE_CLOUD_LOCATION` is unset, and you should leave the location there, so there is nothing to configure.

The location doesn't determine where the model runs your request; on Claude Models on Google Cloud (Anthropic managed), the location is separate from where inference runs. Inference geography is controlled per request. For US-only inference, keep `locations/global` in the URL and set `inference_geo: "us"` on each request, since changing the location variable isn't the way to get it.